**A per-user Windows policy that has no effect**

Tomás manages Windows PCs for a school district. He set a Claude Desktop policy for one group of teachers in their per-user registry area, but the app behaved as if he had done nothing. The district also has machine-wide policy on those PCs.

On Windows, machine policy is stored under `HKLM` and per-user policy under `HKCU`, and machine policy can keep per-user policy from applying. Claude Desktop v18.19841.1 (2026-12-01) added a warning for this case. The log and the diagnostic report name the settings that aren't applied, so Tomás does not have to guess which ones were skipped.

To apply one of those settings, he takes two steps:

1. Set it in `HKLM`.
2. Restart Claude.